**`TodoWriteOutput` in the TypeScript Agent SDK**

`TodoWrite` returns a `TodoWriteOutput` holding two task lists: `oldTodos` is the previous list and `newTodos` is the updated one. Items in both arrays have `content`, `activeForm` and a `status` of `"pending"`, `"in_progress"` or `"completed"`. Claude Code provides this tool when `CLAUDE_CODE_ENABLE_TASKS=0` is set. From Claude Code v2.1.268 (SDK v0.3.268), it needs an opt-in on models other than Claude Opus 4.7, Claude Sonnet 4.6, Claude Haiku 4.5 and earlier.

```typescript
type TodoWriteOutput = {
  oldTodos: Array<{
    content: string;
    status: "pending" | "in_progress" | "completed";
    activeForm: string;
  }>;
  newTodos: Array<{
    content: string;
    status: "pending" | "in_progress" | "completed";
    activeForm: string;
  }>;
};
```